**Field guide to the blocks in a Claude `tool_use` response**

When the Claude Messages API returns `stop_reason: "tool_use"`, each kind of block in `content` asks something different of your code.

**`tool_use`.** This is a call to a client tool, meaning a tool that your code runs. Execute it with the block's `name` and `input`, and return a `tool_result`. With Resumable Messages (beta) enabled, such calls can appear in earlier responses of the turn, and that feature's own steps apply.

**`server_tool_use` with a result block.** The server tool has run. The result block, for example `web_search_tool_result`, repeats the call's `id` in `tool_use_id`.

**`server_tool_use` with no result block.** The call is waiting. The response offers no other marker, and you send no `tool_result` for it.

**`mcp_tool_use` with no result block.** This call is waiting too, and the follow-up request must carry the same `mcp_servers` as before.

**`tool_use` whose `caller` field names a `code_execution` block.** This is programmatic tool calling. The call comes from code running in the `code_execution` tool, not from Claude directly. The shape resembles a waiting server tool, but the code has already started and is paused for your `tool_result` blocks, so sending them resumes it. The user message is the same as in the waiting case, holding `tool_result` blocks and nothing else, and the request also passes back the `id` from the response's `container` field. The result block for `code_execution` appears once the code completes, possibly after more than one round of tool results.

One field outside `content` matters as well. Whenever the response includes a `container`, return its ID in the follow-up request.